**We deleted a customer's user profile and no webhook fired. Is our Enterprise Frontier Safeguards subscription broken?**

Probably not. Deleting a user profile is one of five changes that never produce `user_profile.program_status_updated`, the Claude Platform webhook event saying that a customer's Enterprise Frontier Safeguards (EFS) status might have changed. The other four are:

- a move to `pending` because you marked the customer
- a decline of a user profile that has no EFS approval
- a change that happened before your endpoint was registered, or while it was disabled
- a change whose final delivery retry failed

A platform offering EFS to its customers catches these with a scheduled check running alongside the webhook. A customer's status is in `programs.efs`, which you get from `GET /v1/user_profiles/{id}`.